When the copy of a classifier definition that needs repair is the one on the repository's default branch, a pull request that changes that definition reveals why Claude Approvals refuses it. Claude Approvals is the check on GitHub pull requests that shows whose approval is still needed. The sign that the default branch is where the fix belongs is the check title **A classifier's definition cannot be used**.